Which new Claude models could a company on Microsoft Foundry use as of December 21, 2026? The same two that were offered that day on the Claude API: Claude Opus 5.6 and Claude Sonnet 5.6. The answer was identical elsewhere. On AWS, Amazon Bedrock (`bedrock-runtime`) and Claude Platform on AWS each carried both models. On Google Cloud, Claude Models on Google Cloud had them in its Anthropic managed offering and in its Google managed offering. Microsoft's route was Claude in Microsoft Foundry. Cloud platform users of Claude Opus 5.6 were told to confirm that they meet that model's data retention requirement.